Subtitles for a streaming service are translated in a Claude workspace with a custom cap on requests per minute, while output tokens were never customized. The developer needs one effective number for each kind of cap and fears that a combined listing would show duplicates to reconcile.

No reconciling is needed with the Rate Limits API, an Admin API feature. When the workspace list endpoint is called with `include_inherited=true`, an entry's `limits[]` names each limiter type (for example `requests_per_minute`) exactly once. It covers all types for which the organization has a value on that group, together with any type the workspace overrides. A stored workspace override is shown where one exists; otherwise the organization's value fills the slot.

A single entry can therefore be mixed: the Claude Opus 5.5 group might show an overridden `requests_per_minute` of 1000 beside an inherited `output_tokens_per_minute` of 800000.